Which hosts belong on the list when connecting Claude to Salesforce with a JWT bearer credential? The server that exchanges the JSON Web Token needn't be there, because Claude Tag makes that call itself. Salesforce's token response, however, names an instance, and Claude Tag restricts the access token to the host of that `instance_url`. Omit that host and the token reaches no request at all. For `oauth2_jwt_bearer` credentials in the beta Claude Tag API, limited to Claude Enterprise organizations, the field that must hold it is `allowed_hosts`.